A graduate student on Claude Pro wanted to try Claude Fable 5.2 shortly after its release and asked whether any extra allowance existed for it. The thing to look up is the Claude Fable 5.2 launch offers. For a limited time after the Fable 5.2 launch, these give subscribers on eligible paid plans extra Fable usage.

He should confirm that his plan is eligible and that the offers are still running, because they are temporary. Outside them, the regular Pro rule applies: Fable 5.2 isn't included in the plan's usage limits and runs on usage credits, which pay for usage beyond what the plan includes. The launch offers are separate from the Fable 5 promotion that ended on July 19, 2026.